A new hire on a museum's communications team opens the generated brand guidelines and wants to see at a glance which parts are shaky and why.

The guideline-generation skill of Brand Voice, Tribe AI's plugin for Claude Cowork, tells Claude to present confidence (High, Medium or Low) alongside each section header:

```markdown
## Voice Attributes (Confidence: High)
[content]

## Tone Matrix (Confidence: Medium)
[content — note: no official social media guidelines found, tone inferred from email patterns]
```

For Medium and Low confidence sections, the skill also calls for a brief note explaining why confidence is limited and what would raise it. In the sample above, the note on the Tone Matrix gives the cause: no official social media guidelines were found, so tone was inferred from email patterns. The new hire can read the rating in the heading and the reason just below it.